A deal lawyer is facing an acquisition with more documents than her team can read on schedule. Anthropic's guide "Claude for the legal industry" observes that transactional practices spend the majority of their time on documents that follow standard formats and partner-led review, and says Claude can compress diligence cycles and improve coverage. It lists five illustrative uses: M&A diligence document review and summary memos, pitch book preparation and competitive analysis, comparable transaction analysis, CIM (confidential information memorandum) and offering document drafting, and closing checklist tracking. The first item fits her immediate problem, and closing checklist tracking applies to the same deal. The guide frames such work as having human review before it ships.